Explaining what a run requires and how the customer can trigger it on their own side is the honest response to a request to schedule something, for example the morning production report. The trigger belongs to the host, such as cron or Claude Code's own scheduling where available, and not to a plugin. This guidance closes `shared/scheduling.md`, the scheduling document of Anthropic's Claude for Manufacturing plugin.